**When background agents ask for tool permissions**

The prompt for tool permissions came before launch for Claude Code background agents once version 2.1.20 shipped on January 27, 2026. That version also settled how a certain style of permission rule was read. Claude Code accepted it and gave it the same meaning as `Bash`, and the example given for that style was `Bash(*)`.